**Sticky routing storage: a hash and a model ID**

Sticky routing in the Claude API's server-side fallback beta needs a small record so that later requests of a conversation can go straight to the fallback model. That record has two parts: a hash of the conversation's start and the model's ID. The content isn't stored. For requests under zero data retention (ZDR) or with customer-managed encryption keys, not even this record is made, and those requests have no sticky routing.